An associate handling knockoffs sold on an online marketplace learns that the seller may also be one of the client's customers. Who has to sign off, and has the marketplace route been dealt with? The pre-delivery gate in the cease-desist skill of the ip-legal plugin (Anthropic's claude-for-legal repository), shown before a cease-and-desist (C&D) draft is delivered, displays three matter-specific items that answer this.

It names the approver, taken from the C&D row of the approval matrix in the plugin's practice profile. It lists any automatic escalations from that profile that the matter triggers, such as a customer, a bigger counterparty, a patent or a press-attracting matter. It also shows the parallel-path status for marketplace conduct: filed, queued or declined, or "Not applicable" if the conduct is not on a marketplace.